**Limited networking and the `web_fetch` domain list**

Limited networking and the `web_fetch` domain list are the two controls in Claude Managed Agents (beta) for the risk that an open network lets data out. A typical case is a `bash` command that posts a file to an outside host. Environment networking limits `bash`, which runs in the sandbox. The `web_fetch` tool runs on Anthropic's servers and has its own domain list, which is among the limits on that tool.